**Can I kick off my tool the moment the first argument event streams in from Claude?**

Not from that event alone, because it may hold only a scrap of the arguments. When the Claude Messages API streams a `tool_use` block (Claude's request to call a tool), the input isn't sent as a finished object. It comes in `content_block_delta` events whose delta type is `input_json_delta`, and each `partial_json` value is a fragment of a JSON string:

```json
{"type": "content_block_delta","index": 1,"delta": {"type": "input_json_delta","partial_json": "{\"location\": \"San Fra"}}
```

Here the fragment breaks off in the middle of a city name, with no closing quote or brace. Join the `partial_json` pieces for that block in order, and parse the result once `content_block_stop` marks the block as finished.